Tokens flow back into a Claude fast mode rate limit continuously, which explains why hitting that limit usually costs only a little time. After a `429`, the Anthropic SDK doesn't resend at once. It pauses for a duration the API supplies, tries again, and the request goes through when capacity has returned. That duration is read from the `retry-after` header on the error response, and it is honored ahead of every automatic retry.